Priya Raman, a network engineer at a parks department, likes giving every outside service a short name under the department's own domain. She set up a forwarding name for Claude for Government and planned to point Claude Desktop at it.

That plan breaks sign-in. Claude Desktop reaches Claude for Government through the bootstrap address, stored in the `bootstrapUrl` setting, and an alias the agency creates for itself cannot serve there. This holds for a DNS record, a redirect, and a reverse proxy alike. Two checks collide: the app only accepts sign-in addresses that sit on the host named in `bootstrapUrl`, while Claude for Government only answers sign-in on the host it provided to the agency.

Priya drops the alias and enters the provided host unchanged:

```text
https://<claude-for-government-host>/gateway-api/user/bootstrap
```